**Q: I pre-warm a process with `startup()` when a user opens the chat panel, but plenty of them leave without typing anything. What's the clean way to get rid of the unused one in the TypeScript Agent SDK?**

Call `close()` on the `WarmQuery`, the handle that `startup()` returns. It closes the pre-warmed subprocess without sending a prompt, which discards a warm query that you no longer need:

```typescript
warm.close();
```

For automatic cleanup, note that `WarmQuery` implements `AsyncDisposable`, so it works with `await using`:

```typescript
async function answer(handle: WarmQuery, prompt?: string) {
  await using warm = handle;
  if (!prompt) return;
  for await (const message of warm.query(prompt)) {
    console.log(message);
  }
}
```

In that function the cleanup happens automatically on both paths, whether or not a prompt arrived.